**Q: `events/list` returns -32601. Broken server?**

It is the expected answer from a server without events support. Under SEP-3415, the Model Context Protocol (MCP) Events Extension (created 2026-10-05, status Final), a server that does not offer the extension answers any `events/*` request with `-32601` (Method not found). In the other direction, a client that does not implement the extension never sends these requests at all.

Check the protocol revision as well. The extension is not defined under revision `2025-11-25` or earlier, so methods such as `events/list`, `events/poll`, `events/stream` and `events/subscribe` have no defined behavior there.